A newly hired counsel at a hospital supplier is asked by her chief executive whether the investigation tool can decide if an employee is fired, keep everything privileged, and read every file in the archive.

The internal-investigation skill in the employment-legal plugin of Anthropic's claude-for-legal repository states limits on all three points. It does not make disciplinary decisions: it supports the attorney's findings, not HR's action. It does not guarantee privilege, because privilege depends on how the investigation is structured, not on how the memo is labeled. It also does not process documents it cannot read. When files are in formats that cannot be parsed, the skill tells Claude to flag them for manual review.

She can therefore tell the executive that a header on a memo does not secure protection, and that someone will need to review any flagged files by hand.